When a business owner needs tax-season help but a connection to their accounting or payment tool is unavailable, Claude can still get the data by asking for exported files. It requests three of them: a P&L (profit and loss report) exported from the ledger as CSV, a PayPal transaction history, and a Stripe payout report. This procedure applies if any connector is unavailable. It is named the Desktop / CSV fallback and appears in the connector query guide of tax-season-organizer, a skill in Anthropic's small-business plugin.